# How to get charts in Claude Code and turn off the ones under MCP results

This guide follows Anthropic's changelog entry of November 20, 2026, on charts in the Claude Code terminal.

**Step 1: Check your setup.** Charts and easel, the built-in mod that produces them, are available in Claude Code 2.1.330. The operating systems Anthropic names are macOS and Linux. Your plan should be Pro or Max, or a Team or Enterprise plan that is eligible.

**Step 2: Ask for a chart.** Anthropic's instruction for getting started is to ask Claude Code for a chart. The request goes in your prompt. In the picture that accompanies the announcement, a prompt asks for a chart and the terminal shows blue bars ranking five regions.

**Step 3: Look under metrics results.** A direct request is one of two places where charts turn up. Claude Code also displays charts beneath metrics results that come from MCP servers, where MCP stands for Model Context Protocol.

**Step 4: Switch off the MCP charts if you do not want them.** The place to do this is `/config`:

```
/config
```

Anthropic offers this option to users who would rather not see charts under MCP metrics results. If you want those charts, skip this step.